Getting from a company's past accounts to its equity value takes eight steps in the valuation reference of Anthropic's initiating-coverage skill. Historical financial analysis comes first, followed by projections of revenue and then operating expenses, which lead to unlevered free cash flow. Terminal value and the weighted average cost of capital (WACC) come next, the cash flows are discounted to present value, and enterprise value and equity value close the sequence. This is the Discounted Cash Flow (DCF) process in `valuation-methodologies.md`, in the financial-services repository's equity-research plugin.